**The nested `foundry:` block**

The `foundry:` block sits inside `inference:`, next to `provider: foundry`, and tells a self-hosted Claude Managed Agents server which Microsoft Foundry resource to call:

```yaml
inference:
  provider: foundry
  foundry:
    resource: my-resource
  #model_id_overrides:
  #  claude-opus-5-6: team-a-opus
```

`resource` is the resource's name, the first part of the hostname `<resource>.services.ai.azure.com`. A Foundry request names a deployment, and the server uses the model ID for that name. Uncomment `model_id_overrides` to map a deployment that's called something else.